**`UserPromptExpansion` hook event (Claude Code)**

`UserPromptExpansion` is a Claude Code hook event that runs when a command typed by the user expands into a prompt, before that prompt reaches Claude. A hook is a user-defined handler, such as a shell command, that executes automatically at a set point in Claude Code's lifecycle. Handlers on this event serve to block specific commands from direct invocation, to inject context for a particular skill, or to log which commands users invoke.